# Design note: where the wait comes from in traditional compaction

This note concerns the traditional pattern in the Claude Cookbook's "Session memory compaction" recipe, which uses the Anthropic Python SDK and `claude-sonnet-4-6`. Compaction means swapping a long message history for a summary.

**Trigger.** The traditional pattern writes a single summary at the moment a token threshold is crossed. In `TraditionalCompactingChatSession`, the threshold is `context_limit`, 10000 tokens unless set otherwise. `chat()` opens by testing `current_context_window_tokens >= context_limit` and, when that holds, runs `compact()` over all messages before the incoming one.

**Cost to the user.** The test runs when the user sends a message, a placement the cookbook labels not ideal. The person who just typed must sit through summary generation before the conversation resumes, which is why the approach counts as slow. The recipe's alternative, instant compaction, builds session memory in a background thread.

**The summary request.**

```python
response = client.messages.create(
    model=MODEL,
    max_tokens=5000,
    system=self.system_message,  # Same as main chat for cache sharing
    messages=add_cache_control(self.messages)
    + [{"role": "user", "content": SESSION_MEMORY_PROMPT}],
)
```

The helper `add_cache_control()` puts `cache_control` on the last user message of the history, and the summarizing prompt follows as one more user turn. Keeping the chat's own system prompt lets this call share the prompt cache.

**What comes back.** `SESSION_MEMORY_PROMPT` asks for six parts: User Intent, Completed Work, Errors & Corrections, Active Work, Pending Tasks and Key References. Its `<compression-rules>` favor recent messages, because the end of the transcript is the active context. They exclude pleasantries, acknowledgments and filler, as well as system context that gets re-injected separately. In this class, every `chat()` call sends `self.system_message` through the `system` parameter.